# How to invite a person to your organization with the Claude API

The Claude API's Create Invite endpoint invites a user to join your organization by email. You call it with a POST request to `https://api.anthropic.com/v1/organizations/invites`, and the JSON body says who the person is and which role they get.

**1. Choose a role.** Console and API organizations accept `user`, `developer`, `billing` and `claude_code_user`, and `admin` cannot be assigned through the API. Claude Enterprise organizations accept `user` and `managed`. Inviting with `managed` requires the `write:rbac_groups` scope in addition to `write:members`.

**2. Write the body.** Two fields are enough: `email` and `role`. A third field, `rbac_group_ids`, is optional and can be omitted.

**3. Send the request.** With your key in the `ANTHROPIC_API_KEY` environment variable, run this curl command:

```bash
curl https://api.anthropic.com/v1/organizations/invites \
    -H 'Content-Type: application/json' \
    -H 'anthropic-version: 2026-10-21' \
    -H "Authorization: Bearer $ANTHROPIC_API_KEY" \
    -d '{
          "email": "user@example.com",
          "role": "user"
        }'
```

**4. Check the result.** Success is HTTP status 200, and the body is an invite object with ten fields: `id`, `accepted_at`, `created_by`, `email`, `expires_at`, `invited_at`, `rbac_group_ids`, `role`, `status` and `type`.

Before you invite many people, consider seats. On plans that draw members from a finite pool of purchased seats, each invite automatically consumes a seat from the lowest tier with availability, and no parameter lets you pick the tier. If no seat is free, the request fails with a 400 error instead of buying one.